The owner of three food trucks wants a script that answers "Where is each truck, and what has sold out?" while controlling the order of the lookups herself.

That need for control suits the manual pattern for parallel tool use on the Claude API, in the Python SDK with `ANTHROPIC_API_KEY` set in the environment. `messages` holds her question, `tools` her tool definitions, and `run_tool` is her own function.

```python
client = Anthropic()
response = client.messages.create(
    model="claude-opus-5-6", max_tokens=1024, messages=messages, tools=tools
)
tool_results = [
    {"type": "tool_result", "tool_use_id": b.id, "content": run_tool(b.name, b.input)}
    for b in response.content if b.type == "tool_use"
]
messages.extend([
    {"role": "assistant", "content": response.content},
    {"role": "user", "content": tool_results},
])
final_response = client.messages.create(
    model="claude-opus-5-6", max_tokens=1024, messages=messages, tools=tools
)
```

The assistant turn is added first, then one user message with every result. The repeated call fetches the final answer. Most applications can use the SDK Tool Runner instead.